Suppose a Claude Console organization wants hour-by-hour usage of `claude-opus-5-6` on the `batch` service tier in the `0-200k` context window. A single cURL request to the legacy Usage and Cost API covers all three conditions:

```bash
curl "https://api.anthropic.com/v1/organizations/usage_report/messages?\
starting_at=2025-01-15T00:00:00Z&\
ending_at=2025-01-15T23:59:59Z&\
models[]=claude-opus-5-6&\
service_tiers[]=batch&\
context_window[]=0-200k&\
bucket_width=1h" \
  -H "anthropic-version: 2026-10-21" \
  -H "x-api-key: $ANTHROPIC_ADMIN_KEY"
```

Every condition is its own bracketed filter parameter: `models[]` for the model, `service_tiers[]` for the tier and `context_window[]` for the window.